`estimated_cost.amount` in the Claude Code Usage Report is measured in minor currency units, which means cents when `currency` is `USD`. The field appears in every `model_breakdown` entry, the per-model part of a record from the beta Claude API endpoint `GET /v1/organizations/usage_report/claude_code`. The object below stands for $1.86, not $186. In the same way, an `amount` of 42 in USD is $0.42.

```json
"estimated_cost": {
  "amount": 186,
  "currency": "USD"
}
```